The connector neutrality rule of Anthropic's small-business plugin treats connectors in the same category, such as two accounting ledgers, as peers. Approval gates, the points where a skill waits for the owner's consent before acting, are listed among the things this rule does not change. The rule states that "neutral does not mean permissive" and that every write still needs the owner's yes.